**Questions and answers for a team considering the Vercel plugin for Claude Code**

*What does the plugin change about daily work?*
It integrates Vercel's deployment platform into the development workflow. Production deployments, real-time log monitoring and project configuration all become available without leaving the coding environment.

*How does a project get connected to Vercel?*
A developer runs the setup command in Claude Code:

```
/vercel-setup
```

That command initializes the Vercel CLI, Vercel's command-line interface, and links the project.

*Does setup cover environment variables?*
Yes. The plugin's listing in the Claude plugin marketplace on claude.com counts streamlined project setup with environment variable management among its key features.

*Can logs be watched while debugging?*
Live log streaming is another key feature in the listing. It uses the `--follow` flag and is intended for real-time debugging.

*How many commands does a production release take?*
One. The listing names one-command production deployments as a key feature, alongside log streaming and project setup.

*Must everyone on the team learn the slash commands?*
Commands that begin with `/` are one way in, and natural language is another. Saying "deploy my app to Vercel" or "check my deployment logs" in Claude Code also triggers the plugin's capabilities.